An engineer on another team who can create IAM roles in your AWS account could read your Transcripts and Safety Case files, delete files, or end Anthropic's access to the bucket. Broad Amazon S3 and AWS KMS permissions grant the same reach. Weigh that before hosting more than one bucket in a single account, which is allowed, even across Anthropic organizations, provided each organization keeps a bucket and KMS key of its own and each bucket has a dedicated stack or Terraform folder. These are the account-sharing rules for customer-owned storage in the Enterprise Frontier Safeguards beta.